# How to approve a single connector tool yourself in Claude

A connector links Claude to an outside app and exposes tools that Claude can call. When one tool deserves your personal sign-off, such as a tool that sends email, give it the "Always ask" permission. Claude is built to ask before each use of that tool, both in chat and in Claude Cowork (the paid-plan feature for multi-step tasks), and in every approval mode: Manual, Auto, and Skip. Dispatch and research don't fully support it yet.

**Availability.** The option is rolling out gradually on Pro, Max, Ultra, Team, and Enterprise plans. On Team and Enterprise plans, organization settings take priority, so you may not see it.

**Steps, on the web or in Claude Desktop:**

1. Go to **Customize > Connectors**.
2. Select the connector.
3. Open the **Permissions** tab, which shows **Tool permissions**.
4. Choose "Always ask" on the row for the tool.

**What happens next.** Claude pauses and waits until you either pick "Allow once" or decline. Read each request before allowing it. Auto mode normally has an automated check that reviews actions, and for this tool your answer takes the place of that check.

**Two ways the protection can fall short:**

- Selecting "Always allow" for the tool or for its group overrides "Always ask." This holds even when you make that choice inside a chat or on your phone.
- Only the tool you picked is covered. A different tool, in the same connector or in another one, may let Claude get the same information without asking. Set those tools to "Always ask" as well, if they have the option.